**Claude Fable 5.2, Opus 5.5, Opus 5, Opus 4.8, Opus 4.6: fast mode handling**

Claude Fable 5.2, Claude Opus 5.5, and Claude Opus 5 are accepted in fast mode by default on a self-hosted Claude Managed Agents server that uses `anthropic` or a gateway in the `anthropic-messages` format.

| Model | Result of `speed: "fast"` |
| --- | --- |
| Claude Fable 5.2, Claude Opus 5.5, Claude Opus 5 | Accepted by default |
| Claude Opus 4.6 | Accepted, runs at standard speed |
| Claude Opus 4.8 | Refused, as on the Claude API |